**Decision guide: getting started with Claude for small business**

Four questions cover the early choices for an owner considering Claude for small business, Anthropic's set of ready-to-run workflows.

**How many people are in the business?** For one person, Anthropic recommends the Pro plan. For more than one, it recommends Team. Either plan is month to month. A very small company is typical of the user base, since Anthropic says most owners using the offering run businesses under ten people and many are solo.

**What does Anthropic say about the business's data?** Its statement on training names particular plans: by default, it doesn't train on business data on Team and Enterprise plans. Anthropic also says that customers own their inputs, outputs and data, that it doesn't sell their data, and that it doesn't use what's in their tools to build competing products.

**Which tools does the business use?** If it runs on Intuit QuickBooks, HubSpot, Shopify, Stripe, Gusto or Canva, Claude connects to them, as it does to 25 more tools. If a tool isn't connected, the owner can still supply a spreadsheet, a PDF or a forwarded email, because every workflow runs from those. Anthropic says results get better as tools are connected.

**How does the owner prefer to learn?** Someone who wants in-person practice can look for a hands-on Claude SMB Workshop. Earlier ones were held in Raleigh, Tampa, Bentonville, Savannah and Memphis. An owner who can't attend has two other options: a partner-led virtual webinar or the free AI Fluency course. Atlassian, Alignable, TikTok, Clay and Xero were partners on past webinars.